**Q: Where do language server definitions go in a Claude Code plugin, and which one is used if the same name shows up twice?**

Language servers (LSP servers) can be defined in an `.lsp.json` file at the plugin root, under the `lspServers` key of the manifest at `.claude-plugin/plugin.json`, or in both. The key accepts a path to a `.json` file, an inline map of server name to config, or an array of either.

Claude Code reads `.lsp.json` first and then goes through the declared configs in order. When a name repeats, the later declaration replaces the earlier one. A server called `go` in the manifest therefore overrides a `go` server in `.lsp.json`, and within an array the last entry that uses a name is the one that applies.